An interior-design tool's agent has three kinds of things to remember: each designer's style preferences, general knowledge about fabrics and finishes, and the details of the renovation in progress. The prototype dumps all three into one bucket with folder-like prefixes.

Claude Managed Agents memory stores (beta) work better split by purpose. A memory store holds information that an agent carries across sessions, and the recommended layout is several smaller stores in place of one general-purpose store: one for each user, one for shared domain knowledge, and one for project-specific context. Here that means a store per designer, a materials store and a renovation store.

The reason is the limit of 10,000 memories, which is counted separately for each store. A single bucket spends one allowance on everything, and when it fills, writes to new memories fail. Scoped stores make it less likely that any one of them fills up.